Called directly, the Claude API accepts a newsroom's fact-checking requests. Sent through the newsroom's edge proxy, the same requests come back with a 400 error. The proxy forwards JSON bodies verbatim but keeps only a handful of familiar headers, a rule someone added years ago.

The fact-checker runs on Claude Opus 5.6, a model with preserved thinking, and it sets `thinking.block_binding` so that it can choose `"drop_block"` when earlier thinking fails the prefix check (the API's test of whether the history before a thinking block changed). That setting goes with a beta header:

```
anthropic-beta: thinking-binding-controls-2026-08-01
```

The proxy strips the header and lets the setting through, and a request in that state gets a 400 error. The repair belongs in the proxy: forward `anthropic-beta` and `thinking.block_binding` together, exactly as the caller sent them.